**Q: I've got Claude Code going in my IDE and want to poke at it from my phone. That's what cloud sessions are for, right?**

The feature you want is Remote Control. A Claude Code session in your IDE runs on your own machine, and the same is true of sessions in your terminal and sessions in the Desktop app with **Local** selected. Remote Control lets you reach those local sessions from your phone or browser.

A cloud session is something different: a Claude Code session that runs on cloud infrastructure. Choose a cloud session when the work should run away from your computer, and Remote Control when you want to steer a session that runs locally.